The object-arrival check for Enterprise Frontier Safeguards (EFS) customer-owned storage, a Claude Platform beta, looks for new objects in your bucket as evidence that a workspace's storage change took effect. It proves nothing when a different workspace is already sending data to the same bucket, because objects would keep appearing either way. In that case, ask your Anthropic account team before you send real traffic to the workspace you just attached.